A talent partner at a venture firm helps portfolio companies hire scientists and software engineers. Looking over a Claude plugin before recommending it, she wants to know whether its ways of finding people go beyond one general search.

The Crustdata plugin in the Claude marketplace lists several people search tools by name:

```
crustdata_people_search_db_v2
crustdata_people_search_live_v2
crustdata_people_search_semantic
crustdata_people_search_researchers
crustdata_people_search_developers
```

Two of these, `crustdata_people_search_researchers` and `crustdata_people_search_developers`, carry in their names the groups she recruits most. The remaining three are `crustdata_people_search_db_v2`, `crustdata_people_search_live_v2` and `crustdata_people_search_semantic`. According to the Crustdata listing, people search runs over 1B+ profiles and is used by asking Claude.